**`read_only` access for an outgrown memory store**

`read_only` is the access setting to use when attaching a Claude Managed Agents memory store (beta) that has grown beyond its useful scope. The session attaches the original store this way and also attaches a fresh store for new content. With both in place, the agent can read from the two stores, but its writes go only to the new one.